**I'm careful about cleaning up resources. After `client.with_middleware(...)` gives me a new client object in the Anthropic Python SDK, I should close it once my request finishes, shouldn't I?**

Leave it open. `with_middleware()` lets you add middleware, code that runs around a request, for a single call by returning a copy of your client. That copy has no HTTP client of its own; it uses the same one as the original, which is the reason not to close it. A convenient pattern is to chain the request directly, where `timing_middleware` is a function you defined:

```python
message = client.with_middleware(timing_middleware).messages.create(
    model="claude-opus-5-6",
    max_tokens=1024,
    messages=[{"role": "user", "content": "Hello, Claude"}],
)
```